To compare ad accounts from different platforms using identical dates and a single metric, one Claude marketplace plugin lines them up next to each other. Six platforms are named for this view: ChatGPT Ads, Microsoft Advertising, LinkedIn Ads, TikTok Ads, Meta Ads and Google Ads. The listing that makes this claim, under the heading "Puts every account side by side", is for Opus Growth.